**My imported MCP server isn't working properly. Weren't its environment variables exported? As an admin, can I exclude these servers altogether?**

The names were exported, but the values weren't. Claude Desktop on third-party (3P) writes no values of local MCP servers' environment variables into an export file. Until the user enters those values on the new device, an imported server might fail to work. It might also run without a limit that the user had set in a variable, which matters because the app tries to start added servers right away.

To exclude local MCP servers, set `isLocalDevMcpEnabled` to `false`. That single setting keeps them out of both the export and the import.